Before a classroom observation, an assistant principal has two minutes to skim the plan and see what is being taught and how the period is divided. In a social studies lesson from the `k12-lesson-plan-creation` skill, part of Claude for Teachers, the opening "At a glance" section is meant to hold this.

It gives the grade band, the time, and each material named plainly. It states the lesson's focus within the C3 inquiry framework in plain words. A one-line arc names phases with their minutes, such as "Hook 5 -> source work 20 -> discussion 15 -> exit 10", so the lesson's shape is visible before any detail. The standard appears verbatim in a `special` callout. That is its only verbatim quotation; everywhere else in the plan, standards go by code plus a short gist.